**Do I redo the whole EFS setup every time we sign a new customer?**

You don't. A company offering Enterprise Frontier Safeguards (EFS, in beta for customer traffic) sets up its organization one time: it accepts the terms, connects its bucket and creates its workspaces. All paths begin there. What follows depends on two answers. The first is whether your offering is promptable, meaning end users can send open-ended prompts and get open-ended output. The second is who holds the key and the bucket where safety data goes, you or the customer. Those answers tell you whether to onboard customers individually, use one user profile for your whole application, or set up a customer's own bucket and key after Anthropic approves that customer.